**Our company builds AI products and also deploys AI tools. I take it the ai-governance-legal plugin keeps those two sets of obligations apart?**

Correct. The AI Governance plugin in Anthropic's claude-for-legal repository treats builder obligations and deployer obligations separately. Its setup interview, `/ai-governance-legal:cold-start-interview`, asks early on whether you are a builder, a deployer, or both. For a team like yours that is both, the plugin's skills ask "which hat you're wearing" for each task, so expect to state the role you are acting in task by task and not just once during setup.